**File types covered by Compliance API sensitivity labels**

The Compliance API shows Microsoft Purview sensitivity labels for four kinds of file: Word, Excel, PowerPoint, and PDF. The labels it shows belong to files that an organization's members upload to a chat or project in Claude. Anthropic announced this capability on Dec 9, 2026, as a beta for eligible Claude Enterprise organizations. Confidential is one example of such a label.